Section 16 of the GNU General Public License v3.0 is the "Limitation of Liability". Unless required by applicable law or agreed to in writing, no copyright holder, and no other party who modifies or conveys the program as the license permits, is liable for damages arising from use or inability to use the program. This covers general, special, incidental and consequential damages, including lost or inaccurate data, even if the party was advised that such damages were possible. Anthropic's anthropics/skills repository reproduces it in THIRD_PARTY_NOTICES.md.